# How Claude Desktop on 3P configures a Code session

Claude Desktop on 3P, the third-party deployment of Claude Desktop, runs Claude Code inside its Code sessions. The configuration keys that an administrator sets for the app reach each session by one of two routes. Some are handed over directly and are called always-applied keys. The others are delivered as managed policy.

An always-applied key becomes an environment variable or a launch option of the Claude Code process, and it is in force in every Code session. A user's own Claude Code settings cannot override it, and neither can a `managed-settings.json` file that the organization deploys separately. A few keys are individual exceptions to this rule.

Inference settings belong to the always-applied group. `inferenceProvider` chooses the inference backend together with the provider credential keys, which also supply the credentials:

- `inferenceGateway*`
- `inferenceAnthropicApiKey`
- `inferenceAnthropicAws*`
- `inferenceAnthropicGoogleCloud*`
- `inferenceVertex*`
- `inferenceBedrock*`
- `inferenceFoundry*`
- `inferenceCredentialHelper*`

A Code session therefore talks to the provider and endpoint that tasks in the app use. It normally shares their credentials too, with two exceptions: a session that the organization's launcher starts, and an SSH session that uses an AWS or Google sign-in on the host.

Model choice follows the same route. The entries of `inferenceModels` fill the model picker in Code sessions, and whichever entry comes first is the model that a new Code session starts with by default. Order in that list matters, so an administrator who wants a different default moves that model to the top.